Analytics chat is a Claude Enterprise feature, found in Analytics, for asking about the organization's analytics in plain language. It draws on the same analytics that the account shows elsewhere, which cover usage and spend. In reply to a question, Analytics chat returns two things: a chart and a short summary.